Dmitri's deployment job timed out while storing a payroll-service token for Claude. He ran it again and received HTTP 409, and now he is unsure whether anything was saved.

The job calls the beta Claude Tag endpoint Create Bundle Credential (`POST /v1/organizations/claude_tag/bundles/{bundle_id}/credentials`), which adds a secret to a Bundle. This request can be sent again after a timeout or a 5xx, and it returns 409 if the credential was stored. Reading `error.details.error_code`, he finds `credential_already_exists`. That code means another credential of the same Bundle has the same `allowed_hosts` (the hosts that receive the secret) and the same `path_prefixes` (the starts of the paths that receive it). The duplicate check is on that pair of fields. He should check the code and not only the status, because `credential_host_in_use` also uses HTTP 409.